**History is byte-for-byte unchanged, yet the thinking signature is invalid**

*Claude Fable 5.2 returns ``Invalid `signature` in `thinking` block``, and nothing follows about a different conversation. I diffed the system prompt, tools and messages. Which binding setting suppresses this?*

None of them does. On the Claude API, that leading clause with no "bound to a different conversation" sentence means the thinking block's signature was tampered with. Edited history is not the cause, which explains why your diff found nothing.

A tampered signature is always a 400, regardless of `prefix_mismatch_behavior`, so `"drop_block"` won't avoid it. That setting addresses the other form of the error, where the system prompt, tool list or an earlier message changed. Compare the block's `signature` in your request with the one the API originally returned.